A request lands on Devin's desk at a university: the research office wants an AI tool that takes actions by itself. As head of information security, he has to sign off, yet he has no written process for it, no way to score the risk and no idea what similar institutions decided.

Anthropic describes this exact position on its page for the on-demand webinar "Secure the Advantage: A CISO's Guide to Agentic AI." According to Anthropic, CISOs (chief information security officers) "are being asked to approve agentic AI use cases that didn't exist six months ago." The company adds that they often do so without three things: a governance playbook, a risk model, or a peer benchmark to work from. The webinar, featuring Anthropic Deputy CISO Jason Clinton, is offered as a working framework for these decisions.